**Worked example: zero, null or missing in an Anthropic Go SDK response**

Response fields in the Anthropic Go SDK, the Go library for the Claude API, are never pointers or wrappers, so comparing one with `nil` cannot reveal missing data. The information lives in the struct's `JSON` metadata field, which has a `respjson.Field` for each property. The example uses an illustrative struct of the same shape as the SDK's response types.

```go
type Animal struct {
	Name   string `json:"name" api:"nullable"`
	Owners int    `json:"owners"`
	Age    int    `json:"age"`
	JSON   struct {
		Name        respjson.Field
		Owners      respjson.Field
		Age         respjson.Field
		ExtraFields map[string]respjson.Field
	} `json:"-"`
}

raw := `{"owners": 1, "name": null}`

var res Animal
json.Unmarshal([]byte(raw), &res)
```

The input supplies `owners`, sets `name` to `null` and leaves out `age`. The results are as follows:

| Property | Field value | `.Valid()` | `.Raw()` |
| --- | --- | --- | --- |
| `Owners` | `1` | true | `"1"` |
| `Name` | `""` | false | `"null"` |
| `Age` | `0` | false | `""` |

Reading `res.Age` alone gives `0`, which looks the same as a real age of zero. The call `res.JSON.Age.Valid()` settles the matter: it returns false, so the `0` is only the zero value. A true result requires a present, non-`null` property that unmarshaled successfully, and only `Owners` qualifies here.

`Name` and `Age` both fail `.Valid()`, for different reasons. To tell them apart, compare the raw value with the named values. `res.JSON.Name.Raw() == respjson.Null` is true because the input contained `null`, and `res.JSON.Age.Raw() == respjson.Omitted` is true because the input had no such key.